**Can Claude edit project files from Chat?**

*Hi! I have a project with a folder of documents in Claude Desktop on third-party (3P). If I open a Chat conversation in that project and ask Claude to tidy up a file, will it overwrite my original?*

No. Project folders are read-only in Chat conversations, so Claude doesn't change the files in them from a chat. Files that Claude creates during the conversation go to `outputs/`, the scratch space in that conversation's own working directory.

Project memory is a separate matter. The notes that Claude keeps for a project live under `local-agent-mode-sessions/.../spaces/<projectId>/memory/`, and a Chat conversation inside the project can read and update them.